Only two starting models bring a review of tool input handling into a Claude Opus 5.6 migration, and they are Claude Opus 4.1 and Claude Opus 4.5. A developer upgrading a tool-using Messages API application from either one should look at how the code reads the input before switching to `claude-opus-5-6`. The migration checklist labels this step as checking how you read tool input.